A training coordinator at an architecture firm reads the list of Claude changes each month, yet he still cannot decide which ones belong in his plan for introducing the tools to staff. The list says what is new, and he needs to know what to put first.

Anthropic describes this same problem on its page for the webinar "Claude Rearview Roadmap Review: October 2026." The page says that Claude ships across chat, Cowork, Claude Code and the Claude Platform every month. It argues that a rollout plan depends on knowing what has changed and what matters most, and that release notes "can’t tell you which changes matter for your org." Anthropic's proposed answer was the webinar itself, listed for Oct 22, 2026, in which its product team was to review what had shipped and say what each change meant for admins and users.